# Mid-conversation system messages on the AWS platforms

A mid-conversation system message is an entry with `role: "system"` placed inside the `messages` array of a Claude Messages API request, at the point where a new operator instruction starts to apply. It leaves the top-level `system` field untouched, so the cached prompt prefix stays valid. Two of the AWS routes to Claude, Amazon Bedrock (bedrock-runtime) and Claude Platform on AWS, support the feature with different APIs and different models.

## Amazon Bedrock (bedrock-runtime)

The feature works in the Messages API through InvokeModel only. Converse does not support it. Twelve models accept these messages through InvokeModel: Claude Fable 5.2, Claude Mythos 5.2, Claude Fable 5.1, Claude Mythos 5.1, Claude Fable 5, Claude Opus 5.6, Claude Opus 5.5, Claude Opus 5, Claude Opus 4.8, Claude Sonnet 5.6, Claude Sonnet 5.5 and Claude Haiku 5.5. Claude Mythos 5 is absent from that list.

## Claude Platform on AWS

Both the Messages API and Managed Agents offer the feature here, and they share one model list. In Managed Agents, the instruction is sent as a `system.message` event, which applies to that turn and all later turns. The ten supported models are Claude Fable 5.2, Claude Fable 5.1, Claude Fable 5, Claude Opus 5.6, Claude Opus 5.5, Claude Opus 5, Claude Opus 4.8, Claude Sonnet 5.6, Claude Sonnet 5.5 and Claude Haiku 5.5. No Claude Mythos model appears among them.

## How the two lists relate

Every model supported on Claude Platform on AWS is also supported on bedrock-runtime through InvokeModel. The two additional models on bedrock-runtime are Claude Mythos 5.2 and Claude Mythos 5.1.